A travel-booking assistant saves the status lines that customers saw, such as "Found three fares, checking seat maps next." To give Claude a record of its own notes, the developer pastes those strings into the next request as plain text.

That workaround passes along less than Claude wrote. The lines come from progress updates, the short notes between tool calls that the Messages API fills in when `thinking.display` is `"updates"` and the request carries the `thinking-display-updates-2026-08-18` beta, on supported models such as Claude Sonnet 5.5. The visible text in each update's thinking block is only a summary. The block itself is what hands Claude its complete note on the following request. The developer should keep the saved strings for the interface and add Claude's whole response, thinking blocks included, to `messages`.